Searching the AWS policy list for "Claude" was a reasonable first move for the operations engineer behind a ski resort's snow-report writer, but the word appears in none of the names he needs. He is scripting access to Claude Platform on AWS, the Anthropic-operated Claude API with IAM access control, and the script needs exact strings.

The five managed policies that AWS provides for the platform share one pattern: each name starts with `Anthropic` and ends with `Access`.

```
AnthropicFullAccess
AnthropicLimitedAccess
AnthropicReadOnlyAccess
AnthropicInferenceAccess
AnthropicSelfHostedEnvironmentAccess
```

These are policy names, which differ from IAM action names. Actions live in the `aws-external-anthropic` namespace and follow the pattern `aws-external-anthropic:<Action>`, for example `aws-external-anthropic:CreateInference`. Before he picks one of the five for the snow-report role, he can look up the actions each policy grants in Anthropic's IAM actions reference for Claude Platform on AWS.